**How to find, edit, and recolor a nested text layer in Claude Design by keyboard**

Claude Design arranges layers (text, shapes, images) inside artboards, and some layers contain others. Two routes lead to a buried headline. On Windows, read Enter for Return and Ctrl for Cmd.

**Route one: on the canvas.** Once inside the artboard, press Tab or Shift+Tab to move among layers, or Home and End for the first and last. Return opens a layer that holds others, and Shift+Return backs up a level. Screen readers are told the selection and its position, for example 1 of 5. On the text layer, Return begins editing, and Escape or Tab ends it.

**Route two: the list of layers.**

1. Press Cmd+\ to open the properties panel. Focus moves into it.
2. In the list, go between rows with Up and Down. Right expands a row and then enters it, while Left collapses it and then moves out.
3. Press Return or Space to select that layer on the canvas. Return again edits a text layer.

Select with Return before pressing Delete, Backspace, or Cmd+X, since those keys affect the canvas selection, not necessarily your current row.

**Recolor it.** Pop-ups in the panel, including color and font, take focus on opening and close with Escape. While you choose a text color, the picker reports whether contrast against the background is good or poor.

**Finish.** A second Cmd+\ closes the panel and puts focus on the top bar's "Properties" button. Only with the panel closed is the floating toolbar over your selection available. F6 reaches it, arrows or Tab move through its controls, Home and End jump to the ends, and Escape returns to the canvas, selection kept.